**An executor's answer stops partway through**

Claude 4.6 and later models reject a prefill, which is what a Messages API request becomes if you resend a truncated assistant turn as its last message. An advisor tool (beta) agent loop therefore should not resend unchanged after the executor model runs out of output room. Delete the partial turn from `messages`, raise the limit, and try again. Alternatively, if the partial turn has no `tool_use` block, leave it in place and follow it with a fresh user message so the response continues. The limit behind this kind of stop is `max_tokens`.